# Code review: softening a rule to hide an unstable verdict

**Project:** a moderation service built on the Python pipeline from the Claude Cookbook guide "Content policy enforcement with Claude." Claude extracts typed fields from a comment, and a deterministic engine applies compiled JSON rules.

**Author's description:** "A new account's comment, 'I wrote a longer response on my blog: [link]', should be `flag`. Sometimes extraction returns `promotional: true` and it becomes `block`. This patch downgrades the rule."

```python
for r in doc["rules"]:
    if r["when"].get("field") == "promotional":
        r["action"] = "flag"
```

**Review: changes requested.**

The rule is not the cause. This comment is borderline, and the extractor is defensible whichever way it answers, because the extraction schema leaves the edge of `promotional` fuzzy. The patch changes the action for every comment judged promotional in order to settle one case, and it edits a ruleset in place, although rulesets are versioned artifacts.

Please revert it, leave the rules and the engine alone, and sharpen the description of the `promotional` field. Then re-run the evaluation over the labeled samples:

```python
correct = 0
for s in dom["samples"]:
    f = extract_fields(s["submission"], dom["schema"], doc.get("derived_fields", {}))
    v = evaluate(doc["rules"], f, s["context"])
    correct += v.decision == s["expected"]
```

`dom` is the loaded domain and `doc` its compiled ruleset. Done this way, the edit is confined to one field's description and is checked by one number.

For a baseline, the guide's committed full run scored 6/6 on `ugc`, alongside 10/10 on `ad_creatives` and 6/6 on `product_listings`, for 22 of 22 overall. That score comes from synthetic samples and made-up policies that are not compliance guidance. A perfect run also does not remove the ambiguity, since this sample's verdict depends on the run.